**Q: Some of our routings have a blank revision. It's safe to think data-consolidate treats those as the current rev, right?**

No. A routing lists the operations for a part, and the data-consolidate skill in the Claude for Manufacturing plugin brings routings into its joined plant dataset where routing data exists. When a routing carries no revision, the skill's rule is "revision unknown, never assumed current." Claude is told to treat that routing's revision as unknown, so a blank is never read as meaning the current revision of the routing.